**I keep hearing that someone at PwC built an "executive assistant" in Claude Code. I'm new to all this, so what is it, and what does it actually produce?**

The term comes from PwC partner Ussama Baggili, in a customer Q&A with Anthropic. His team used Claude skills and Claude plugins to package PwC's proposals and offerings into a systemized way of working, and he calls the result "essentially an executive assistant in Claude Code." Its output is a slide deck. By Baggili's account, he can hand it any question he is given, and within minutes it returns a deck that carries PwC's branding along with diagrams, workflows and content.